**My proxy forwards only the `data:` payload. Is the event type lost?**

*I relay Claude Messages API streams to a browser and drop the `event:` lines along the way. Can the client still work out what each payload means?*

It can. Each server-sent event (SSE) in a Messages API stream has two parts: a named event type, such as `event: message_stop`, and associated JSON data. The JSON repeats the name in its `type` field. Here is a text update:

```sse
event: content_block_delta
data: {"type": "content_block_delta","index": 0,"delta": {"type": "text_delta", "text": "ello frien"}}
```

The top-level `type` matches the SSE event name, so your client can switch on it. The `type` nested inside `delta` is a separate value that describes the kind of update.